An e-commerce team plans a weekend sale and wants its product-description agent to work freely through the rush. The developer's plan is to switch the spending limit off on Friday and switch it back on Monday for the same long-lived job.

That plan fails on Claude Managed Agents (beta). The limit is a session budget, a hard ceiling on a session's spend, and removing it is one-way: once a session's budget is gone, the session cannot be given another.

To keep a cap available, change the budget and leave it in place. On Friday, update the session with a larger `max_list_cost`, for example `{"amount": "20000", "currency": "USD"}`, which is $200 because amounts are US cents. On Monday, update it again with a lower figure. A lower cap is accepted as long as it is strictly greater than the list cost the session has already consumed.